Twenty models can back an agent that mounts GitHub repositories and uses the GitHub MCP server in the Claude Managed Agents beta. From the 4.x generation there are `claude-opus-4-5-20251101`, `claude-haiku-4-5-20251001`, `claude-sonnet-4-6`, `claude-opus-4-6`, `claude-opus-4-7` and `claude-opus-4-8`. The rest are `claude-haiku-5-5`, `claude-sonnet-5`, `claude-sonnet-5-5`, `claude-sonnet-5-6`, `claude-opus-5`, `claude-opus-5-5`, `claude-opus-5-6`, `claude-mythos-preview`, `claude-mythos-5`, `claude-fable-5`, `claude-mythos-5-1`, `claude-fable-5-1`, `claude-mythos-5-2` and `claude-fable-5-2`.